Availability and BAA coverage are separate properties of a Claude Code or Cowork feature in a Claude Enterprise organization that has the HIPAA configuration applied. Availability says whether members can use the feature, and coverage says whether the organization's Business Associate Agreement (BAA) with Anthropic covers it. A feature can be available and still not be covered, so both need checking. Only a feature marked Covered should be used to process protected health information (PHI).